`<preserve-rules>` is a tagged block inside `SESSION_MEMORY_PROMPT`, the prompt that the Claude Cookbook's Python recipe "Session memory compaction" sends to Claude to summarize a long conversation. It names six kinds of content that the summary must always keep whenever they are present in the transcript:

```text
<preserve-rules>
Always preserve when present:
- Exact identifiers (IDs, paths, URLs, keys, names)
- Error messages verbatim
- User corrections and negative feedback
- Specific values, formulas, or configurations
- Technical constraints or requirements discovered
- The precise state of any in-progress work
</preserve-rules>
```